**I've been using tool search on the Claude API and deferring literally every tool, since deferring saves tokens. Good idea?**

Pull a few back out. Tool search with deferred loading keeps a tool's definition out of the input until it's needed, which suits the extras in a large catalog. Claude has to search for a deferred tool before calling it, though.

Keep the 3 to 5 tools that your agent uses most loaded in the normal way, so Claude can call them with no search first, and mark the rest `defer_loading`. Anthropic's triage-agent test on an earlier Claude model had this shape: the agent's own two tools stayed loaded, the extras were deferred, and the run cost was flat for catalogs of up to 502 tools.